# Worked Example: Lowering the Bill for a Scheduled Issue-Triage Agent on Claude Platform

A team runs an issue-triage agent on the Claude API as a recurring scheduled job, with prompt caching already on. They want to spend less and work through their options in order.

**Move the job to the Batch API.** No engineer sits waiting for the triage output, so the job fits batching, which is the biggest free lever for unattended agent work after caching. The Batch API halves the price of every token, cached or not, and delivers results any time within 24 hours. The team batches its evaluation runs and a backfill of older issues for the same reason.

**Confirm compatibility.** Before switching, they verify that the job uses no fast mode, no message threads, and no Claude Managed Agents session, since batching does not combine with any of those. It uses none of them.

**Audit the text the model reads.** In Claude Code they run the `prompt-audit` command from the Claude API skill, which reports prompt text and request code written for a different model:

```text
/claude-api prompt-audit
```

They also review the agent's tool descriptions and skills, which tend to hold the same leftovers.

**Turn to the tradeoffs.** With these free savings taken, the team considers the levers that place a single model between cost and intelligence: model choice, effort, re-running failures at a higher setting, budgets and caps, and an elapsed-time clock. Their model has a newer version, so they test the upgrade first. Had there been no newer version, an effort sweep on the current model would have been the starting point.